Priya clicked through a setup wizard on claude.ai, closed the tab, and now can't find the long string that her server needs in order to connect. She was creating a Claude Code self-hosted environment (public beta on Team and Enterprise plans), and the string is the environment secret, which the runner process on her server reads from a file.

The admin UI labels this secret an "environment key". It is copied on the creation wizard's second step with the **Copy environment key** button, and claude.ai shows it only once. A lost secret therefore has to be replaced: an Owner opens the environment's **Configuration** tab on the **Cloud environments** admin page and selects **Issue new key**, then revokes the old key on that tab after the new one has been rolled out to the runners.

The secret also has a fixed lifetime. It expires 365 days after creation.